**Can I trust that every request arriving through my MCP tunnel came from Anthropic?**

It's Claude Enterprise, the traffic is encrypted, and Anthropic restricts who can use the tunnel. What could a system in the middle still do?

**Answer:** No, you can't. A system sitting between Anthropic and your proxy can do two things that the tunnel's TLS session doesn't prevent:

- **Drop traffic**, so that requests don't get through.
- **Inject requests** of its own to your proxy, even though tunnel access is restricted.

In that session Anthropic verifies your proxy's certificate, but the session doesn't prove that Anthropic sent a given request. The proxy doesn't authenticate its caller either. Each MCP server must therefore authenticate its own callers, so require OAuth on all of them.